**Fields any Claude Code hook event will take**

Ending Claude's turn, explaining why it ended, warning the user, and emitting a terminal escape sequence all use fields that a Claude Code hook can include in its JSON on any event: `continue`, `stopReason`, `systemMessage`, and `terminalSequence`, in that order. A fifth, `suppressOutput`, is accepted as well but does nothing. Depending on the event, the values may be thrown away, or the `systemMessage` text may go to a place other than the transcript. Together these five are the universal fields.